**The seven-day wait for a Claude team's API credits**

Seven days of an active Claude Team plan must pass before the team's credits can be claimed, and the claim is made by a Team Owner or Primary Owner. This matters to anyone upgrading to Team from Claude Max or Ultra after claiming credits there, because the upgrade ends the Max/Ultra link. The credits in question are the monthly API credits.